**Q: I run execution infrastructure. My understanding is that an agent investigating an execution problem can look but can't push a fix on its own. Do I have that right?**

Yes, that matches Anthropic's guide "The AI investment firm," which lists "Agents stay out of production paths" as one of its controls. Agents that investigate execution problems work with read-only access, so they can inspect systems without changing them. They also stay out of the latency-critical path, the part of the system where speed matters most.

When an agent has a fix, it proposes the change as a pull request, and an engineer reviews it.